**Question:** Two bugs in my app: the invoice data Claude returns sometimes breaks my parser, and my `create_order` tool sometimes gets malformed arguments. Is that one fix or two?

**Answer:** One feature with two modes. Structured outputs, launched in beta on November 14, 2025, came with a mode for each need. JSON outputs was the mode for structured data responses, so it matches your invoice problem, where the response itself must follow a schema. Strict tool use was the mode for validated tool inputs, so it matches the arguments sent to `create_order`. At launch, both modes were available for Claude Sonnet 4.5 and Claude Opus 4.1, and you enabled the beta with the header `structured-outputs-2025-11-13`.